An associate drafting talking points sees a return of 0.14 for one fund and an enormous return for another that launched recently. Her boss also wants to know how each fund did last quarter.

Anthropic's `/alts-brief` skill, in the Claude for Financial Advisors plugin, has rules for each issue. It tells Claude to check whether IRR (internal rate of return) arrives as a decimal fraction before displaying it. An implausibly large result gets flagged as reflecting an early or unusual cost basis, rather than presented as a return the advisor can explain. On the quarterly question, the skill treats returns as inception-to-date: there is no per-quarter IRR to report, so Claude doesn't compute one from period figures. Claude must also say whether figures are net or gross, and it doesn't mix the two in one comparison.